A design lead runs her brainstorming sessions on shared canvases in Zoom and wants an AI client connected to them. She has the address used for meeting search and assumes it covers the canvases too.

Zoom hosts a separate surface for them, Whiteboard MCP, where MCP is the Model Context Protocol that standardizes how AI systems connect to external tools and data. The Zoom plugin for Claude, in the anthropics/knowledge-work-plugins repository, gives two transports for it:

| Transport | URL |
|---|---|
| Streamable HTTP (recommended) | `https://mcp-us.zoom.us/mcp/whiteboard/streamable` |
| SSE (fallback) | `https://mcp-us.zoom.us/mcp/whiteboard/sse` |

She uses the Streamable HTTP address, since that is the recommended one, and keeps the SSE address as the fallback. For further guidance she opens the plugin's dedicated whiteboard skill, `whiteboard/SKILL.md`, because the Zoom plugin covers Whiteboard MCP there.